Some hosts can't run an interactive Claude Code session, and some people receive an environment secret from an Owner without holding that role themselves. Both cases call for the manual steps for setting up a Claude Code self-hosted environment (public beta, Team and Enterprise plans), because the guided setup is interactive and needs an Owner sign-in. The work alternates between two places: create the environment on claude.ai, start the runner process in the host's terminal, then go back to claude.ai to confirm the runner and send it a session. Anyone handed the secret of an existing environment skips creation and starts with the runner.